**`work.poller()` and its TypeScript and Go equivalents**

`work.poller()` is the Python SDK's poller for self-hosted Claude Managed Agents (beta). The TypeScript SDK offers it as `new WorkPoller()` and the Go SDK as `environments.NewWorkPoller()`. It polls the environment's work queue and gives your code each claimed session. Launching the sandbox for that session is left to you. Use it in place of the `ant` CLI command `ant beta:worker poll --on-work` when you want your own code, not the CLI and a spawn script, to claim work.